**Our app uses Claude to send a summary after each meeting. We're considering letting users customize the recap or chat about it. What would change?**

The classification could move from non-promptable to promptable, the two classes that Claude Platform uses for offerings built on Claude. A meeting recap is non-promptable, on the grounds of limited instructions, if only you write the instructions and end customers can't add to or change them. They hold a meeting and get a summary.

The product is promptable if end customers can get open-ended output in any of three ways: tailoring the instructions in their own words, prompting edits to the recap, or opening a chat. Both features on your roadmap fall in that territory, so check whether either one would let users obtain open-ended output.